**I heard Claude once corrected a Deepgram engineer's diagnosis of a customer problem. Did that really happen?**

Yes, Anthropic's case study on Deepgram describes it. A customer reported a sustained text-to-speech degradation, and a Deepgram engineer pointed the company's incident-response skill at it. That skill is Claude Code with access to Loki and Prometheus.

It returned the correct diagnosis, which was a low-baseline server-side stream error and not an outage. It also supplied the exact client-side fix, reconnect-on-1011. That result corrected the engineer's earlier guess about the problem. The reply went out signed "Sent using Claude."